**Q: If the judge keeps botching its plan, I assume /math-proof:siege just aborts and I lose the run?**

Usually not. In the math-proof plugin's `/math-proof:siege` skill, the `ledger.py` script can answer a round's plan with `RETRY: <correction>`. The plan judge is then relaunched as the next attempt, with the correction added as the first paragraph of its brief. If the plan step fails three times, the verdict is `TAIL: <reason>`, and the run leaves the round loop for the proof tail, the closing steps that draft and finalize `proof.md`. It stops and reports only when there is nothing to draft from, meaning no `summary.md` and no `.answer.md` or `.partial.md` file exists at all.